**Temporarily turning off thinking mode in Claude Code**

A Claude Code user who wanted thinking mode disabled only for the moment got a short way to do so on September 16, 2025, in version 1.0.115. The control lived in the prompt itself: the user typed two characters there, and thinking mode was temporarily disabled. Those two characters were `/t`.